**New to this. How do I make Docker Compose forget the wrong tunnel domain? I don't have a setup token.**

If your Claude Enterprise MCP tunnel uses a server certificate issued by the setup component, work in the deployment directory on the first host, after correcting `.env` there. Delete the stored domain:

```bash
sudo rm data/tunnel-domain
```

Run setup immediately afterward. Without a setup token for the correct tunnel, this is the only command you need:

```bash
docker compose run --rm -T setup
```

If you did get a setup token for the correct tunnel, pass it to setup through `API_TOKEN` instead. Skip all of this when only an added host has the wrong value. Research preview tunnels in claude.ai must be on release 3.0.0 or later.